Three routes to Claude run through AWS, and all of them let the Anthropic SDK emit OpenTelemetry spans for Messages API requests on any Claude model. They part ways over Managed Agents. For both Amazon Bedrock and Amazon Bedrock (bedrock-runtime), the SDK tracing support on record stops at the Messages API. An AWS-based team that also wants SDK spans for its Managed Agents requests finds that support on Claude Platform on AWS.